**I figured a Claude Enterprise export would recover old or deleted chats when we migrate. Anything else I should know before setting dates?**

It won't recover them. Content that a user has deleted, or that your retention settings have removed, isn't included in any Claude Enterprise export. Check your retention period before you set the timeline for moving to Claude Desktop on 3P (Claude Desktop on a third-party provider).

The Primary Owner's account also needs attention. Primary Owners don't see the personal "Export data" button, so use your pilot to test how the Primary Owner's own history will move.